# Auditing an agent's dependencies before leaving the cloud environment

Before switching a Claude Managed Agents (beta) workload from an Anthropic-run cloud environment to a self-hosted sandbox, look for anything that leans on cloud-only features. Four of them stop working after the switch. The example below audits an agent that fixes failing tests in a codebase. "Worker" means the program you run to execute the agent's bash and file tool calls.

| What the agent relies on today | After the switch | Action |
| --- | --- | --- |
| A `github_repository` session resource for the code | Not available | Mount the repository yourself |
| A `file` session resource holding a test log | Not available | Stage the log yourself |
| Repository skill discovery | Not available | Stop depending on it |
| Environment variable credentials in a vault | Not available | Stop depending on them |
| Preinstalled runtimes and packages | Not supplied | Provide what the tests need on the worker |
| A memory store of past fixes | Depends on the platform | See below |

The first two rows count as one lost feature, session resources, which is how five rows add up to four features.

The runtime row is easy to overlook, since preinstalled software was there without any setup on your part. A self-hosted sandbox contains whatever your worker provides, so the audit has to name each language and package explicitly.

For the memory row, check where you access the service. Memory stores generally carry over: in a self-hosted sandbox they are downloaded to `/mnt/memory/` and synced by the worker. On Claude Platform on AWS and on Claude Models on Google Cloud (Anthropic managed), they don't carry over, because only cloud environment sessions can use them there.